Four hex color codes, `#d4e4f7`, `#4a6fa5`, `#c0c0c0` and `#fafafa`, together make up one theme's complete palette in Anthropic's theme-factory skill. In that order they are named Ice Blue, Steel Blue, Silver and Crisp White, which amounts to two blues, a silver and a white. The theme that uses this set is Arctic Frost, defined in `skills/theme-factory/themes/arctic-frost.md` in the anthropics/skills repository on GitHub.